A team building an automated code-fixing service has hand-written glue that lets one agent pass chores to a helper agent. They want evidence from a hosted version of this pattern, and they need to know what that evidence covers.

Claude Managed Agents has its own multiagent orchestration, the `multiagent_20261001` type, and Anthropic's subagent measurement ran on it. The setup used one predefined agent as the subagent, with inline agents and dynamic workflows turned off. Claude Opus 5.5 orchestrated and Claude Haiku 5.5 served as subagent. The workload was 134 repository coding tasks, graded pass or fail by tests hidden from the agent, with five attempts per task in each of three runs.

Reported costs are token costs at list prices with 5-minute prompt caching. They exclude session runtime, which the team must account for separately when estimating its bill.